**Q: My custom instructions say "use the web when it helps." That should be enough to let the pre-meeting skill in Claude for Financial Advisors search freely, shouldn't it?**

It isn't. The `pre-meeting` skill names that exact phrase as general guidance that does not count as specific. What does count is asking for a search, or giving specific guidance on when and where to use one, whether in the request, later in the conversation or in your own instructions. In that case Claude is told to search as you said and no more widely, tell you the results are from the web and not from a vetted provider, and put them in the chat unless you said otherwise. Wherever the results land, they carry that same marking.